A university lecturer is planning a seminar in which thirty students will use Claude to look up blockchain data. His department has no budget for data subscriptions, and he does not want to spend the first session handing out credentials and fixing sign-in problems.

BlockchainQuery, a plugin in the Claude marketplace, removes both obstacles. The Pocket Network Foundation provides it as a free public good, so access to the data costs the class nothing. It also works without API keys or authentication: an API key is a credential that identifies a caller to a service, and BlockchainQuery's listing states "No API key required." Each student can follow the "Add to Claude" link on the BlockchainQuery listing and have Claude query any of the 60+ networks that the plugin reaches through Pocket Network's decentralized RPC gateway.